# Decision guide: can't sign in, or can't find projects, in the Claude Science desktop app

This guide covers the standalone Claude Science desktop app. Claude Science is now in Claude, and access to the app ended on December 16, 2026 (January 8, 2027 for Enterprise).

**Does sign-in stall at claude.ai?** There are four possible causes:

- Access to the app has ended for your plan.
- Your account can't use the desktop app.
- The redirect from the browser couldn't return. In a browser tab or in the Windows app, choose **Paste code instead**.
- Your Team or Enterprise organization hasn't enabled Claude Science yet.

**Did a pasted code fail?** If the app says the code wasn't recognized or was issued for an earlier sign-in attempt, select **Open on web** again, approve access, and paste the whole new code. The message `PKCE state missing or expired` calls for a different response: select **Back** and go through the sign-in steps again.

**Are you signed in, with projects missing?** Work out where you made them.

- *On another computer.* They won't appear here, and that is by design. The app keeps work on the computer where it's installed, so every computer begins with its own projects. The earlier ones remain on the other machine.
- *On this computer, under another sign-in.* This happens, for example, after a move from a personal plan to an organization's Team plan. The projects are still in that sign-in's folder but don't show up automatically. Select **Review** on the banner at the top of the home screen, or go to **Settings > General > Account** and select **Review** next to **Access previously saved Claude Science work on this computer**. On Team and Enterprise plans, no banner plus a grayed-out setting means that your admin controls it.